**Q: Filed one annual report yesterday. How do I log it in the corporate-legal tracker?**

Use the manual update mode of the entity-compliance skill in anthropics/claude-for-legal:

```
/corporate-legal:entity-compliance --update
```

The attorney tells Claude what was filed, when, and for what fee. The skill's own example is "We filed the Delaware annual report for [Entity] on March 1. Fee was $450." Claude is then to change four fields in the compliance tracker: `last_filed` takes the March 1 date, `last_fee` becomes $450, `status` is set to `current`, and `last_updated` in the metadata is refreshed. If the plugin's profile lists your role as Non-lawyer, a new `last_filed` date needs an explicit yes that an attorney or qualified registered agent reviewed the filing.